**Lever triage in the Claude Cookbook latency guide**

"Latency Optimization on the Claude API," a Claude Cookbook guide published November 2, 2026, sorts its latency levers into three groups before running its final test. Clear wins help latency and cost without any tradeoff. Ruled-out levers don't fit the product's shape, degrade latency, or push accuracy below the quality bar. The remaining levers need testing. The guide applies the clear wins as its new baseline and runs a multivariate test, meaning every combination of settings, only on the third group. The reason it gives is that testing every combination of all levers would blow past a reasonable budget.